A senior developer at a game studio is tired of two things: team knowledge gets documented only after the work is done, and quality checks happen only when a phase ends. Anthropic's AI-native SDLC playbook, which reworks the software development lifecycle (SDLC) around AI, addresses them in its Build and Test stages. In the Build stage, tests and code are generated by AI rather than handwritten. Institutional knowledge is maintained as versioned, machine-readable `CLAUDE.md` files and skills, whereas the traditional approach writes documentation after the main development happens. In the Test stage, the traditional QA gates at stage boundaries give way to continuous evals, meaning evaluations, woven through implementation. For him, this means keeping what the team knows in versioned files that a machine can read, and running evals during implementation.